**Q: I do the books for a company that holds crypto in TRES Finance. Is there an official way to work with TRES from Claude Code, and where do I get it?**

Yes. The TRES Finance plugin is the official plugin from TRES Finance (tres.finance) for Claude Code, and it covers blockchain accounting workflows, ledger management and transaction analysis.

Be careful about where you install it from. The plugin is listed in Anthropic's GitHub repository anthropics/claude-plugins-community, which is deprecated and will be archived and then deleted. That repository's README tells users to find plugins at claude.ai/plugins instead. It also warns that plugins installed from the community marketplace may stop loading and should be installed again from claude.ai/plugins.